# The common shape of browser tool use blocks in the Claude Messages API

The Claude Messages API includes a browser toolset, a group of tools that act on browser tabs. A call to one of these tools is represented by a tool use block, and each tool has its own block type: `BrowserMiddleClickToolUseBlock`, `BrowserMouseMoveToolUseBlock`, `BrowserNavigateToolUseBlock`, `BrowserNewTabToolUseBlock` and `BrowserReadConsoleToolUseBlock` are examples. All of these follow one layout with six fields.

| Field | Content |
|---|---|
| `type` | `"tool_use"`, which is also the default |
| `id` | A string matching `^[a-zA-Z0-9_-]+$` |
| `caller` | A `ToolUseCaller` |
| `input` | An object specific to the action |
| `name` | The fixed name of the tool, such as `"navigate"` |
| `toolset_name` | `"browser"` |

The `id` pattern admits letters, digits, underscores and hyphens, and it requires at least one character. Because `type` and `toolset_name` are constant across these blocks, `name` and the type of `input` are what distinguish one action from another.

The `caller` field records which party invoked the tool call. There are two possibilities: the model invoked it directly, or a server tool invoked it on the model's behalf.

Separate from the blocks, the API defines a config override object for individual tools in the toolset. The names follow the tool names: `BrowserMiddleClickConfig` holds the overrides for `middle_click`, `BrowserMouseMoveConfig` for `mouse_move`, `BrowserNavigateConfig` for `navigate`, `BrowserNewTabConfig` for `new_tab`, `BrowserReadConsoleConfig` for `read_console` and `BrowserReadNetworkConfig` for `read_network`. A tool such as `navigate` therefore has three related types: a config object, an input object (`BrowserNavigateInput`) and a tool use block.